Freelance game developer Luis can't finish installing Claude Code on his Mac. The error names a path inside `~/.cache/claude`, and he plans to change the owner of that single folder.

For Claude Code on macOS and Linux, the repair covers every install directory at once. It applies when one of them isn't writable or when the install error names a path inside one:

```bash
sudo mkdir -p ~/.claude/downloads ~/.local/bin ~/.local/share/claude ~/.local/state/claude ~/.cache/claude
sudo chown -h $(whoami) ~/.claude ~/.local ~/.local/bin ~/.local/share ~/.local/state ~/.cache
sudo chown -R $(whoami) ~/.claude/downloads ~/.local/share/claude ~/.local/state/claude ~/.cache/claude
```

The `mkdir` line creates the directories. The first `chown` gives Luis ownership of `~/.local/bin` and the parent directories. The second `chown` handles the install directories together with their contents. After all three lines, he runs the Claude Code install command again.